Step 3 of the Asana plugin's `/asana-setup` instructions, "Authenticate & verify", covers what happens once Asana's V2 MCP server has been added to Claude Code. On first use, Claude Code opens the browser at Asana's consent request, and the user approves it. The user then runs `/mcp` and confirms that `asana` shows as **connected**. A final test is an ordinary request to Claude, such as "list my Asana workspaces".